A bug ticket lands on the board of a fantasy-football draft helper: "reasoning field always blank, parser probably broken." The TypeScript parser is fine. It finds blocks of type `thinking` in the Claude API response and reads `block.thinking`, which really is an empty string.

The `display` setting inside the `thinking` object decides whether a model's reasoning comes back as text. On Fable 5/5.1/5.2, Mythos 5/5.1/5.2, Opus 4.7 and later, and Sonnet 5 and later, its default is omitted, so blank thinking text is expected behavior. Readable text must be asked for with `display: "summarized"`:

```typescript
const response = await client.messages.create({
  model: "claude-opus-5-6",
  max_tokens: 16000,
  thinking: { type: "adaptive", display: "summarized" },
  messages: [{ role: "user", content: "Running back or wide receiver at pick 14?" }],
});
```

The ticket is closed by changing the request, and the parsing code stays as it is.